A language-tutoring agent on Claude Managed Agents is switching MCP providers. The old OAuth app had no secret; the new one does, and its provider expects that secret in the body of token requests. The developer copied the old settings and needs to know which line to change.

It is `token_endpoint_auth`, inside the `refresh` block of the `mcp_oauth` credential stored in the vault, Anthropic's managed credential store. Its `type` takes one of three values:

- `"none"`: a public OAuth client with no secret, written `{type: "none"}`.
- `"client_secret_basic"`: a confidential client, secret sent via HTTP Basic auth.
- `"client_secret_post"`: a confidential client, secret sent in the request body.

Both confidential types also carry `client_secret`. The old provider matched `"none"`; the new one needs:

```json
"token_endpoint_auth": {
  "type": "client_secret_post",
  "client_secret": "..."
}
```

`client_secret` is write-only and is never returned in API responses.